**Which setup fields are not tied to one platform?**

Tomás maintains one React Native codebase for a fitness studio's iPhone and Android apps, with Zoom classes embedded. Before splitting his setup code by platform, he wants to know which settings carry no platform label.

The Zoom plugin, a partner-built Claude plugin in Anthropic's knowledge-work-plugins repository, answers this in its Wrapper API Reference for the Zoom Meeting SDK React Native package. The init config, the object handed to `initSDK(config)`, has three fields that the reference does not mark as Android or iOS:

```ts
jwtToken?: string
domain?: string
enableLog?: boolean
```

The `?` means that each field is optional. `jwtToken` and `domain` take strings, and `enableLog` takes a boolean. The reference's other init fields each carry a platform label, so these three are the ones Tomás can start with for his shared configuration.